A colleague at a mapping-software company made a root certificate months ago for claude.ai's connection to the tile-metadata server. A new hire, asked to deploy another copy of the stack, is about to make a fresh root to be tidy.

A Claude Enterprise MCP tunnel has two places for certificate authorities (CAs), and a new CA takes one of them. With "Your own server certificate", reuse is the right move when a CA was already created for this option and is active on the tunnel. The new hire takes that CA's `ca.crt` and skips two steps: creating the CA and adding it to the tunnel.

The remaining steps still apply. Issue `tls.crt` and `tls.key` directly from that CA, check the server certificate and continue only if it passes, then give it to the proxy through `certificates.serverCertSecret: tunnel-tls` and the `tunnel-tls` Secret.